**Q: I spend half my day digging through Outlook and OneDrive and pasting things into Claude. Is there a way to let it look at my Microsoft stuff directly?**

Yes. Claude's Microsoft 365 connector lets Claude search, analyze, and act on your Outlook email, your calendar, and your OneDrive files. You ask for what you need, and Claude pulls the right information or takes the action. The reach depends on the kind of account you connect: SharePoint and Teams are included only with a work or school account, meaning one issued by your company or school. With that account type, an admin has to set up the connector first, and actions such as sending email work only if the admin has enabled write tools.